Before Claude can send a draft or manage a calendar event, the user must have enabled send access. Before it can draft a message, triage a conversation or manage a contact, the user must have enabled write access. Wherever these permissions have not been turned on, the matching actions are unavailable. These rules apply to Spark, an email plugin in the Claude marketplace.